A board member asks Tomás, the head of a bid team, whether staff at other companies actually keep using AI tools once they are handed out, and whether proposal writing gets any faster. Tomás wants two reported figures he can attribute properly.

Anthropic's case study on Quantium, a data analytics and AI consulting firm, gives him both. It reports that 89% of Quantium's team members used AI daily in their work. It also reports that, with Claude, complex client proposals took hours instead of weeks. The first number speaks to the board member's question about regular use, and the second to turnaround on client documents. Tomás should present them as results Anthropic published about Quantium specifically, since they describe that one company's experience with Claude.